**Q: Copyright infringement in the claim-chart templates: how many elements, and anything to do before filing?**

Two elements, plus a precondition to suit. The claim-chart skill's element templates in Anthropic's claude-for-legal repository base copyright infringement on 17 U.S.C. § 501 and list ownership of a valid copyright and copying of constituent elements of the work that are original. The template's caveat warns that registration (or preregistration) is required before an infringement suit is filed, citing *Fourth Estate Public Benefit Corp. v. Wall-Street.com, LLC*, 586 U.S. 296 (2019). It also notes that substantial similarity analysis varies by circuit. The two-element list is a baseline and not the controlling law, so confirm it against the statute or the applicable pattern jury instruction.